When a request for a Claude Tag Bundle's allowed and blocked hosts fails, error handling has two kinds of failure to cover. One kind is the set of general HTTP errors that any Claude API method can return. The other is a set of codes listed for the beta List Bundle Domains endpoint, for example `claude_tag_writes_not_enabled`, which a client reads from the response body at `error.details.error_code`.